A help-desk technician at an engineering consultancy gets a ticket: a developer says a permission mode her colleagues in another office use is turned off on her laptop. The technician checks the Claude Desktop on 3P configuration and finds nothing that disables it.

The mode in question is **Auto mode**, and two things can switch it off in Code sessions. The first is the desktop key `autoModeEnabled`, which controls the mode and is passed directly to the Claude Code process. The second is a separately deployed Claude Code managed-settings file, which can also turn the mode off.

That makes `autoModeEnabled` an exception among always-applied keys, most of which a separate `managed-settings.json` cannot override. The technician's next step is to look for a Claude Code managed-settings file deployed to that laptop and see whether it turns Auto mode off.